**Iterate over everything stored in Claude's Files API, in Ruby. Which call?**

Use `client.files.list` from the Anthropic Ruby SDK, and combine it with `auto_paging_each` to step through the results one entry at a time:

```ruby
client.files.list.auto_paging_each do |stored_file|
  p stored_file
end
```

`list` enumerates the files held by the Claude Files API, and the block receives each of them in turn. It is one of five methods on `client.files`; the others are `upload`, `download`, `retrieve_metadata` and `delete`, so a script that walks the listing can inspect or remove files through the same object. The Files API has left beta, which means no beta header is sent, provided the SDK is at version 1.64.0 or later.